**Q: We were going to have our brand designer build the Claude Design design system alone. One person should be enough, right?**

The recommended approach is to involve designers from both brand design and product design. A design system is what keeps Claude Design projects true to your brand, typography, color palette, and component patterns, so it has two areas to cover: brand identity and product UI patterns. Designers from both disciplines can make sure it covers each of them.

Keep your brand designer on the job and add someone from product design. For organizations on Team and Enterprise plans, the recommended group for this setup phase is 2–4 trusted designers and design leads across brand and product design.